Questioning thousands of legal documents at the same time, and seeing the exact passages behind each answer, is a capability advertised on the Claude Marketplace by a legal AI platform built on Claude. Users upload contracts, filings, or case materials, and the tool reads across the whole set. The listing calls this document analysis, and the platform offering it is Harvey.